**When I present the AI Fluency pK-12 deck, do I have to click through every slide in order? Sometimes I need to skip ahead or go back to an earlier part.**

You have three ways to move around the deck in Claude Academy's "AI Fluency for pK-12: Train the Trainer" course. The on-screen Back and Next buttons step through the slides, and the arrow keys on your keyboard do the same job. To skip ahead or return to an earlier part of the workshop, use the "Jump to section" menu. You present the deck from the course lesson called "Deck and facilitator guide".